**Q: Interns are building a demo in the same Console organization as our main app. What's the way to limit what the demo spends from our Team plan's API credits?**

Give the demo its own workspace in the Claude Console organization and set that workspace's spend limit. The step is needed because the credits included with a Claude Max, Ultra, or Team plan form one shared balance. All usage of covered products in the linked organization draws from it, whether it comes from the Claude API, Claude Managed Agents, the Claude Agent SDK, or the playground. The demo and your main app are therefore spending from the same pool, and the workspace's spend limit is what caps the demo's spending.